Rows fetched with a single member's access to a data source make up the saved query results of a Claude Data dashboard, and those results are part of what the Compliance API exports. The exported records of a dashboard or of a Claude Motion film can also identify people. This material sits in `files/_data.jsonl`, the content file within the ZIP archive that `GET /v1/compliance/apps/code/artifacts/{artifact_id}/content` returns for `claude_dashboards` and `claude_motion` Artifacts.